**Claude Code self-hosted environments**

A self-hosted environment runs Claude Code cloud sessions on runners that an organization deploys inside its own network. The feature is in public beta on Team and Enterprise plans. Each runner executes arbitrary, model-directed code on the organization's infrastructure, and it does so on behalf of everyone who can dispatch a session to the environment. Because of that exposure, the operator should work through deployment hardening before the environment is connected to any production system.